**Recipe: a shell loop that finds retired names before `anthropic` Python SDK 1.x goes in**

Several identifiers are distinctive enough that one fixed-string search locates them. The loop below runs ripgrep with `-n` (line numbers) and `-F` (literal matching) over a project's own directories. Naming those directories keeps virtualenvs, `.git`, build output and vendored code out of the results; adjust the paths so those four stay excluded in your layout.

```bash
for s in completions.create HUMAN_PROMPT AI_PROMPT max_tokens_to_sample \
         BetaBase64PDFBlockParam READ_MAX_BYTES ProxiesTypes Transport \
         ProxiesDict compaction_control; do
  echo "== $s"
  rg -n -F "$s" src/ tests/ docs/
done
```

Read the output in three groups.

1. **Text Completions.** The first four strings, `completions.create`, `HUMAN_PROMPT`, `AI_PROMPT` and `max_tokens_to_sample`, belong to the Text Completions API. The 1.x Python SDK has removed that API, so SDK code containing them cannot stay as written.
2. **Exports.** `BetaBase64PDFBlockParam` and `READ_MAX_BYTES` were renamed or removed in 1.x. For the others, the import origin decides: `ProxiesTypes` and `Transport` count when they come from `anthropic`, while `AsyncTransport` and `ProxiesDict` count when they come from `anthropic._types`. Because matching is by substring, the `Transport` search also returns `AsyncTransport` lines, along with transport classes from other libraries, so check each import statement.
3. **Compaction.** `compaction_control` shows where the code uses the tool runner's client-side compaction. Every such place goes on the review list for the move from 0.x.

After 1.x is installed, `pyright` or `mypy` output makes a good cross-check on this list, since a type checker flags nearly all required edits.